`--transform id -r`, used on a list endpoint of Anthropic's `ant` CLI for the Claude API, emits one bare ID per line. Output in that form composes with `xargs`. A second flag, `--max-items N`, bounds the result set, so there is no need to pipe through `head`. The example below combines both on the beta Managed Agents list of agents and returns a single ID.

```sh
ant beta:agents list --transform id -r --max-items 1
```